# How to record tool output in Claude Code traces

By setting one or two environment variables, you can have Claude Code attach what a tool returned to its trace. The data arrives as a span event named `tool.output` on the `claude_code.tool` span. These steps assume that Claude Code's OpenTelemetry tracing (beta) is already on.

## 1. Turn on content logging

```bash
export OTEL_LOG_TOOL_CONTENT=1
```

Read and Bash calls can now record the event. On Claude Code v2.1.283 or later, so can MCP tools, WebFetch, and WebSearch.

## 2. Decide whether you need Edit and Write

```bash
export OTEL_LOG_TOOL_DETAILS=1
```

Edit and Write calls produce `tool.output` only with both variables set. The second one isn't limited to those two tools and adds arguments elsewhere in your telemetry, so check what else it exposes first.

## 3. Read the attributes

* `content`: the text that Read returned. With details on, it also covers the text that a Write call was asked to write.
* `output`: for Bash, the combined output with stderr interleaved into stdout. For an MCP tool, WebFetch, or WebSearch, it is the result prepared for Claude, made of text blocks joined by newlines, with a placeholder such as `[image]` standing in for an image or document.
* `diff`, `file_path`, `bash_command`: the Edit tool's structured patch, the target path, and the Bash command string. All three need `OTEL_LOG_TOOL_DETAILS`.

To learn which tool produced an event, look at `tool_name` on the parent span.

## 4. Handle truncation

Every attribute is cut at the content limit, 60 KB by default. A shortened attribute comes with `<attribute>_truncated` and `<attribute>_original_length`.